HR/Total Rewards, in the international-expansion skill of Anthropic's employment-legal plugin, must be involved before an offer is made to a foreign hire. Its tasks are benefits benchmarking, compensation benchmarking against the local market, and confirming which benefits are mandatory and which are supplemental. Legal asks HR which benefits are legally mandatory in the country and which are merely market-standard, so that the company does not accidentally promise more than required or less than market. Legal also asks whether the standard equity package is competitive there or whether local practice differs significantly.